Later rounds and queries need a way to refer to the one claim a proof still lacks. `/math-proof:siege`, in the math-proof plugin, supplies it by having the judge log that claim as OPEN under the locator `roundN_plan` on first statement and on every rewording, retracting the OPEN line that the new wording replaces. Two more records accompany this missing statement in the summary. One is the judge's sketch, limited to fifteen lines, of why it should be true. The other gives a line per query spent so far, showing locator, approach taken and yield.